**First day with the Plugins API. My laptop gets a 403 and our CI runner gets a 401. Aren't those both just "bad key"?**

They point to different problems. The CI runner's `401` means that the `x-api-key` header is missing or that the key in it is not recognized. Your `403` commonly means that the key lacks the scope, or permission, that the endpoint requires.

The Plugins API is for Claude Enterprise organizations and needs an Enterprise Admin API key. `GET` endpoints accept `read:plugins`, `POST` and `DELETE` endpoints accept `write:plugins`, and some endpoints also accept other scopes. A `403` has other causes too, such as uploading to a member's own plugin.